The Common Room plugin links Claude to Common Room's MCP (Model Context Protocol) server and adds ten skills for the most common sales rep workflows. According to its README, every output is grounded in real Common Room signal data. That data has four parts: 1st-party product signals, 2nd-party community signals, 3rd-party intent signals, and research from RoomieAI and Spark.